**`max_jwt_lifetime_seconds` compared with `token_lifetime_seconds`**

`max_jwt_lifetime_seconds` and `token_lifetime_seconds` live on different Anthropic resources and time different tokens when an Azure Kubernetes Service (AKS) pod uses Entra Workload Identity to reach the Claude API. The first is a federation issuer setting: it caps the span from `iat` to `exp` on the incoming Microsoft Entra token. The second is a federation rule setting, `600` in the example rule, and it fixes how long the Anthropic access token returned by the exchange lasts. The Anthropic SDK refreshes that access token.

```json
{ "token_lifetime_seconds": 600 }
```